**Lovable plugin, Claude Code: which slash commands?**

There are three main ones, each tied to a common workflow:

```
/lovable:build
/lovable:iterate
/lovable:db
```

`/lovable:build` is for creating a new Lovable app. `/lovable:iterate` is for sending change requests to a project that already exists. `/lovable:db` is for managing a project's Cloud Postgres database. In short, you pick the command by the kind of job: a new app, a change to an existing app, or database work. The Lovable plugin also exposes further Lovable tools beyond these three, but these commands are its main entry points in Claude Code.